# Six follow-up projects in the ElevenLabs <> Claude cookbook

After its tutorial notebook, production script and troubleshooting advice, the ElevenLabs <> Claude cookbook in the anthropics/claude-cookbooks repository proposes six projects. They are suggestions for developers who have become comfortable with the cookbook's voice assistant, which joins ElevenLabs speech-to-text and text-to-speech with Claude's responses.

The first is a Meeting Note-Taker, which records and transcribes meetings in real time and then uses Claude to generate summaries, action items and key takeaways from the conversation. Next comes a Language Learning Tutor for practicing conversations in any language with real-time feedback. The cookbook says that Claude can correct pronunciation, suggest better phrasing and adapt the difficulty to the learner's skill level.

The Interactive Storyteller turns the assistant into a choose-your-own-adventure game. Claude narrates and responds to the player's spoken choices, and each role has a different voice character. With the Hands-Free Coding Assistant, a developer describes code changes, bugs or features aloud while keeping both hands on the keyboard, a setup that the cookbook recommends for rubber duck debugging or pair programming solo.

Two more ideas complete the list. The Voice-Activated Smart Home is a natural conversation interface for controlling home devices, meant for complex questions like "Is it cold enough to turn on the heater?" instead of simple on/off commands. In the Personal Voice Journal, the user speaks a daily entry, and the cookbook suggests having Claude organize entries by theme, track mood over time and surface relevant past entries when they are needed.